**Timeline of a Zoom Video SDK Web Session, and What Breaks at Each Stage**

The stages below draw on the Video SDK web troubleshooting guide in the partner-built Zoom plugin for Claude (anthropics/knowledge-work-plugins).

**Stage 1: Get the SDK object and create the client.** NPM users import `ZoomVideo` directly. The CDN (content delivery network) build exposes a global called `WebVideoSDK` instead, and `ZoomVideo.createClient()` fails until `ZoomVideo` has been assigned from its `.default`.

```javascript
// NPM
import ZoomVideo from '@zoom/videosdk';

// CDN
const ZoomVideo = WebVideoSDK.default;  // Note: .default!

const client = ZoomVideo.createClient();
```

**Stage 2: Join.** After `init()`, the app calls `join()`, which can fail with "Invalid signature". The JSON Web Token (JWT) may be expired, which its `exp` claim reveals, or malformed. The SDK key or secret may be wrong, or the topic may differ from the token's `tpc` claim. The remedy is to generate the JWT on the server, check its expiration (typically 24 hours), confirm the topic matches `tpc`, and confirm the SDK key.

**Stage 3: Get the media stream.** Only once `await client.join(...)` has finished does `const stream = client.getMediaStream();` work. Any earlier, the result is `undefined` or `null`.

**Stage 4: Show video.** Awaiting `stream.attachVideo(userId, VideoQuality.Video_360P)` yields a video element, which the app itself must insert, for example with `container.appendChild(videoElement)`.

**Stage 5: Catch up, if joining mid-session.** Videos of participants already present do not appear automatically. The guide waits 500 ms after the join, loops over `client.getAllUser()`, and runs `stream.attachVideo()` plus an append for every user who has `bVideoOn` true and a `userId` other than `client.getCurrentUserInfo().userId`.